**Hooks in Claude Code**

Hooks in Claude Code are shell scripts that fire on events, such as before a tool runs, after a file edit, or when Claude is waiting on the user. A common first one is a Notification hook that pings the desktop when Claude needs input. The same mechanism can run a linter after every edit, post to Slack, or block edits to protected paths.